**How to find documentation for Claude in Amazon Bedrock**

Claude in Amazon Bedrock refers to Claude models made available in Amazon Bedrock. Its documentation is in the Claude in Amazon Bedrock user guide.

1. Go to the Claude Help Center at support.claude.com and open the Amazon Bedrock collection.
2. Select the article titled "Where do I find Claude in Amazon Bedrock documentation?", dated March 16, 2026.
3. Follow the link in that article. Its whole answer is one instruction: visit the Claude in Amazon Bedrock user guide.

The article holds no technical material of its own, so a developer who wants to read the documentation continues on to the user guide.

Some nearby questions have Help Center articles of their own, which appear as related articles beside this one. A person who is new to the service can read "What is Amazon Bedrock?", and someone who does not yet have access can read "How do I get access to Claude in Amazon Bedrock?". The question of which AWS Regions offer Claude models is the subject of "What AWS Regions are Claude models available in Amazon Bedrock?".